**Q: Two colleagues use the same Teams messaging tool in Claude. It stopped asking one of them for confirmation but still asks the other. Why would that be?**

An earlier personal choice can explain it. In Team and Enterprise organizations that added Claude's Microsoft 365 connector before November 9, 2026, 11 Outlook, Calendar, and Teams write tools carry a limit that makes members confirm each use. Once that limit ends for a tool the admin has set to Always allow, a member's past Always allow choice for that tool can take effect right away, and Claude can stop asking that person.

Everyone else is still asked by default, outside "Automatically approve" mode, until they choose Always allow themselves. Your second colleague may simply never have chosen it.